Twelve is the largest number of chess positions or puzzles that one Claude plugin's listing says will work in a single PDF. This option sits beside the plugin's review of full, finished games, in which the user pastes a game to see where it turned. Both uses belong to Chess Analysis, which is listed in the Claude marketplace.